Every request naming `claude-3-7-sonnet-20250219` has failed with an error since February 19, 2026. For an application, the fix Anthropic recommends is moving to Claude Sonnet 4.6. For a researcher, the External Researcher Access Program is the route for requesting continued access. The errors occur because that ID belongs to Claude Sonnet 3.7, which was retired on that date.